Token counting is one of the Claude API features missing from Claude for Foundation Models, the beta Swift package that brings Claude into Apple's Foundation Models framework. The package's scope is set by the Foundation Models provider protocol: capabilities that the protocol can express are surfaced, and the rest are not available. Token counting falls in the second group, so the package gives an app no access to it.